A developer who ships weekly fixes to his code-review plugin has added a step to his release script's notes: "fill in the submission form again." He dreads repeating it every Friday.

He can delete that step. A plugin listed in Anthropic's directory is updated without resubmitting. After the first submission, he keeps the listing current by merging to the tracked branch, the branch of his GitHub repository that the directory follows, just as he normally releases. The directory picks up each commit and scans it. Once that version is published, the directory serves it to the people who have the plugin. A merge therefore does not reach users immediately, since the scan and publication come first. He can follow progress and publish new versions at claude.ai/directory/manage.